Compaction is the Claude API pattern for conversations that are likely to reach or exceed the context window limit. It summarizes earlier context into a compaction block, and the summarizing happens server-side. Long-running agents are the usual case. Compaction differs from context editing, which clears stale tool results and thinking blocks and produces no summary of them.